The SVGs in the npm package `@ebi-gene-expression-group/anatomogram` style every element with this default:

```
fill:none;stroke:none
```

With no fill and no stroke, the anatomy is invisible. A prompt asking Claude to build an explorer from these files should therefore give two instructions. First, apply default fills and strokes after the SVGs load and before any other styling. Second, remove the `visibility:hidden` attribute in JavaScript.